A design lead at an architecture firm found a useful add-on made by an outside developer and wants his team to use it in Claude. He asks the firm's security analyst whether an automatic check means he can stop vetting where such things come from.

The analyst says no, and explains how Claude's skill and plugin security scanning for Enterprise plans works. The feature, announced in beta on August 6, 2026 and off by default, checks third-party skills and plugins for malicious content automatically when someone uploads or edits them. The check happens before they can run in the organization, and an edit triggers it just as an upload does.

Anthropic is explicit about the limit: "It's one layer of protection, so still install only from sources you trust." The design lead therefore still has to decide whether he trusts the developer before installing.